A string like `page_MjAyNS0wNS0xNFQwMDowMDowMFo=` in a Claude Code usage response is an opaque cursor that leads to further records. Suppose a first call used `starting_at=2025-09-08` with `limit=20`. The next call keeps that date and hands the cursor back, with an Admin API key in `ANTHROPIC_ADMIN_KEY`:

```bash
curl "https://api.anthropic.com/v1/organizations/usage_report/claude_code?\
starting_at=2025-09-08&\
page=page_MjAyNS0wNS0xNFQwMDowMDowMFo=" \
  -H "anthropic-version: 2026-10-21" \
  -H "x-api-key: $ANTHROPIC_ADMIN_KEY"
```

Large datasets are read this way through the stable, cursor-based pagination of the Claude Code Analytics API and its `page` parameter.